A craft brewery's inventory assistant has a script that pings its model every morning, because the lone developer fears waking up to find it switched off. The model is Claude Opus 4.6, and the word "legacy" beside its name is what started the worry.

Claude Platform publishes a lifecycle status and a retirement commitment for this model, and these tell him more than the ping does. The status of Claude Opus 4.6 is Active (legacy): a newer Opus model exists, but `claude-opus-4-6` can still be called. The model came out on February 5, 2026, and it will be retired no sooner than February 5, 2027. That second date is the earliest possible retirement, not a fixed shutdown day.

He can put February 5, 2027 on his calendar as the end of the guaranteed period and schedule a move to Claude Opus 5.6 ahead of it.